**Q: Sending the `managed-agents-2026-04-01` header already. Does that alone give my agent dynamic workflows?**

No. In Claude Managed Agents, dynamic workflows (in beta, released October 9, 2026) are switched on in the agent's configuration. Besides sending that beta header, set the agent's `multiagent` field to:

```json
{"type": "multiagent_20261001", "workflows": {"type": "enabled"}}
```

The agent can then write a workflow, a program that runs many agents in phases and combines their results, and the server runs it in the background as a workflow run. To steer the agent, say in its system prompt when it should start a run. To track progress, read the session's event stream and follow the `workflow_run.*` events.